For an afternoon, an engineer on a home-security advice app watched session events, waiting for one that announced a change of model. She wanted to count how often a substitute answered after a safety classifier declined a request. Her counter stayed at zero.

It always would. In self-hosted Claude Managed Agents with the `anthropic` provider (the Claude API), another Claude model can answer a declined request, a behavior called model fallback, and no event reports it. The trace is on the session itself: if a fallback model wrote the latest reply, retrieving the session shows that model's ID where the agent's own model ID would be.

A working counter retrieves the session after each reply and compares the model ID shown with the ID that the agent names. A mismatch means a fallback. The check has to run per reply, because the ID reflects the latest one.